# What a Claude Desktop export zip file contains, and who can read it

Claude Desktop connected to Claude for Government can export your data to a zip file that you import on another computer. The move is available when your organization allows it and both computers run Claude Desktop 6.6395.0 or later on the same operating system.

The scope of the file follows the computer account, not the person. An export gathers the Claude Desktop data of the Windows, macOS, or Linux account you're logged in to, and it contains only what's stored on the computer you export from. People who log in to a computer with the same account share one history, so an export from that account holds their data alongside yours.

Each file is labeled with the ID of your tenant, which is your agency's Claude for Government deployment. During import, Claude Desktop compares that label with the tenant you're signed in to and checks that the two match.

The tenant label isn't a lock, because the zip file isn't encrypted. Anyone who has the file can read it. That includes passwords or keys written anywhere in your data, for example in a chat, in a file, or in the arguments of a local MCP server.

Conversations show how much can be inside. The file carries the chats and Cowork tasks that fall in the date range you select, and archived tasks count too. Their attached files and output files travel with them, and so does what Claude read from files and connectors while working. On the new computer, you trust each chat or task the first time you continue it: Claude Desktop shows a **Resume imported session?** prompt, and you click **Trust and resume**.